An on-call assistant for site reliability engineers started with six tools and now has 35, with more added each month. The developer maintains a keyword router that guesses which definitions to send, and it keeps guessing wrong.

The Claude API's tool search tool can replace the router. Claude searches the catalog itself and loads only the definitions it needs. Any one of these conditions is reason to use it:

- There are 10 or more tools.
- Tool definitions consume more than 10k tokens.
- Tool selection accuracy drops as tools are added.
- Multiple MCP servers are aggregated (200+ tools).
- The tool library grows over time.

This assistant meets the first and last conditions. To adopt the feature, the developer adds the search tool to the `tools` array, leaves it non-deferred, and marks the on-demand tools with `defer_loading: true`.